**Q: So our support bot started with a dozen tools and we keep bolting on more every sprint. A friend mentioned Claude can look tools up as it needs them? Is that real, or some experimental thing?**

It is real, and it is called the tool search tool. Built for large tool catalogs, it enables Claude to discover tools dynamically and load them on demand, which matches a bot whose tool list keeps growing. Your friend may remember it as experimental because it first shipped in beta on November 24, 2025. That changed on February 17, 2026, when the tool search tool stopped requiring a beta header on the Claude API. If you copy an example written between those two dates, the beta header for tool search in it is no longer needed.